Users of Wei's budgeting app stare at a spinner while the agent works. His OpenAI Agents SDK code awaits `Runner.run(agent, msg)` and then reads `result.final_output`. As part of his port, he would like to show steps as they happen.

The Python Claude Agent SDK replaces that call with `ClaudeSDKClient`, an async context manager. He sends the message with `.query(msg)` and iterates `.receive_response()`, which delivers each tool call, each text block and the final result in order as they arrive:

```python
from claude_agent_sdk import ClaudeAgentOptions, ClaudeSDKClient

options = ClaudeAgentOptions(
    model="claude-sonnet-5-5",
    setting_sources=[],
    permission_mode="default",
)

async def run(msg):
    messages = []
    async with ClaudeSDKClient(options=options) as client:
        await client.query(msg)
        async for event in client.receive_response():
            print(event)
            messages.append(event)
    return messages[-1].result
```

The `print` line is where his progress display goes. The last event's `.result` takes the place of `final_output`.